**Aggregating internal transfers alone in TRES Finance**

A TRES Finance rollup rule, which consolidates repetitive sub-transactions per interval, can be limited to internal transfers, with the rollup paired to its inflow. This behavior is off by default. Turning it on also causes the system to set `mergeWithInflowTx` and `runInternalTransferClassificationOnRollups`.

```json
"rule": {
  "internalAccountId": 123,
  "assetId": "ethereum_native",
  "platform": "ETHEREUM",
  "balanceFactor": "OUTFLOW",
  "fees": "EXCLUDE",
  "rollupInternalTransfersOnly": true
}
```

As the tres-rollup-rules skill for Claude Code describes it, the switch is the optional field `rollupInternalTransfersOnly`, whose default value is false.